Moving an end customer's Claude API traffic to another workspace in the same organization normally leaves their attribution ID usable as it is. It keeps working unless the destination workspace has a different profile attached, an attachment you aren't able to swap out or take off. This portability exists because a user profile, the record for one end customer, belongs to the whole organization, which is also why you don't create profiles per workspace.